**Q: We got hit with a DMCA notice over one of our videos. What will the claude-for-legal takedown skill actually look at, and what do I get back?**

Use `/ip-legal:takedown --respond`, the triage mode of the takedown skill in the ip-legal plugin of Anthropic's anthropics/claude-for-legal repository. The skill has Claude read the incoming notice and assess five things: license, fair use, defects, the host's §512(g) compliance, and the sender's credibility. Four options are then presented: comply, counter, engage or ignore. Claude makes a recommendation among them and writes a triage memo. You can supply the notice by path:

```
/ip-legal:takedown --respond ~/Downloads/youtube-takedown-notice.pdf
```

As with every output of the plugin, the memo is a draft for an attorney to review.